`betas` is an optional argument, typed List of String, on the `anthropic_beta_claude_tag_slack_channels` data source of the Anthropic Terraform provider. Its entries are values to send in the `anthropic-beta` header. They come in addition to two other sets of values: `experimental-claude-tag-2026-10-21`, which this data source always sends, and whatever the provider's own `betas` setting contains. Leaving the argument out therefore does not remove the Claude Tag value from the header.

```hcl
data "anthropic_beta_claude_tag_slack_channels" "example" {
  slack_workspace_id = "T0123ABCD"
  # experimental-claude-tag-2026-10-21 is sent with or without betas
}
```